For months, a hobbyist board game designer has asked Claude for SVG card icons and small HTML score trackers. Lately the process looks a little unlike what he remembers, and he has begun to wonder whether something is wrong with his account.

His icons and trackers are artifacts, Claude's term for outputs such as HTML or React apps, markdown documents, mermaid diagrams and SVGs. When code execution and file creation is on, as it is by default on Free, Pro, Max and Ultra plans, Claude creates artifacts with its computing environment, a private sandbox where it writes and runs code. That is why the experience may look slightly different from what long-time users know. Artifacts themselves remain supported, so he can keep requesting them. If a result seems broken and not merely different, the thumbs up/down functionality in the chat is the way to report it.